# How to Generate a Claude Code Plugin Agent with the plugin-dev Template

The AI-Assisted Agent Generation Template, part of the agent-development skill in the plugin-dev plugin, turns a plain description into an agent file in four steps.

**1. Describe the agent you need.** Before writing anything, answer four questions. What task should the agent handle? When should it be triggered? Should it be proactive or reactive? What are its key responsibilities?

**2. Send the generation prompt.** Load the agent-creation-system-prompt, then send Claude this text, replacing `[YOUR DESCRIPTION]` with your agent requirements:

```
Create an agent configuration based on this request: "[YOUR DESCRIPTION]"

Return ONLY the JSON object, no other text.
```

**3. Collect the JSON.** The template expects a JSON configuration back from Claude, holding the values `identifier`, `whenToUse` and `systemPrompt`.

**4. Convert the JSON into an agent file.** Create `agents/[identifier].md`, using the identifier as the file name. Copy `identifier` into the frontmatter field `name` and copy `whenToUse` into the frontmatter field `description`. The `systemPrompt` value does not go into the frontmatter. It becomes the Markdown body that follows the closing `---` line:

```markdown
---
name: [identifier from JSON]
description: [whenToUse from JSON]
model: inherit
color: [choose: blue/cyan/green/yellow/magenta/red]
tools: ["Read", "Write", "Grep"]  # Optional: restrict tools
---

[systemPrompt from JSON]
```

If the identifier is `code-quality-reviewer`, for example, the file is `agents/code-quality-reviewer.md` and its frontmatter begins with `name: code-quality-reviewer`.